**Measuring budget is running short at the combinations stage. What gets cut first?**

Cut changes first, then configurations. In an eval-based latency search on the Claude API, combinations are sets of changes switched on together, and configurations are model x effort x thinking settings. When trimming changes, keep those with the largest measured effects and any that moved the second wait, the additional wait you track alongside the one you chose to shorten. If that still doesn't fit the budget, remove configurations, but keep the best one for each of the search's two results: the fastest eligible at no more than today's cost per task, and the fastest eligible within the cost limit.